A finished agent task leaves its transcript behind in Claude Managed Agents (beta). Sessions, meaning agent instances running in an environment to carry out a task, hold state, and a session's transcript lasts until the developer removes it. This persistence is why the feature does not qualify for zero data retention, abbreviated ZDR. Only one arrangement is treated differently, and that is Managed Agents running self-hosted under Legacy ZDR.